**Decision Guide: Does Data Agent Kit Starter Pack Match Your Work?**

Three questions help in comparing a team's needs with what the Data Agent Kit Starter Pack plugin, found in claude.com's Claude marketplace, says it offers.

*Who does the work, and on which cloud?* The plugin's skills are specialized for data engineers and database practitioners on Google Cloud. Someone in either role on that platform is the intended user.

*What tasks come up?* Compare the team's backlog with the four areas in the plugin's marketplace listing. A team that needs a complex data pipeline architected has a match. So does one that transforms its data with dbt, and one that writes notebooks in Spark or BigQuery SQL. The fourth match is a need to orchestrate workflows end to end across the data ecosystem of Google Cloud, which the listing also calls GCP.

*Which services do the workflows touch?* For orchestration, the listing names four Google Cloud services:

- BigQuery
- Spanner
- BigLake
- Dataproc

BigQuery shows up twice in the plugin's stated scope, once as the SQL used in notebooks and once as a service that end-to-end workflows can span. Spanner, BigLake and Dataproc are named in connection with orchestration.

A data engineer on Google Cloud who maintains dbt transformations and coordinates a workflow across BigQuery and Dataproc fits the plugin's description on role, task and service.